**Q: I like to request as few scopes as possible. Should I turn on `omitOfflineAccess` for Claude Desktop's Workforce Identity sign-in as a matter of course?**

No. Turn it on only if your identity provider rejects `offline_access` on this client, as happens with a PingFederate public client that doesn't have the Refresh Token grant type enabled.

In Claude Desktop on 3P (third-party inference) with Google Cloud's Agent Platform, formerly Vertex AI, `omitOfflineAccess` is a boolean attribute of `inferenceVertexWorkforceOidc`. The app requests `offline_access` so that the provider returns a refresh token for silent renewal. With `omitOfflineAccess` set to `true`, there is no refresh token, and users sign in again each time the ID token expires, typically about once an hour.